**Q: In Claude's connector sign-up dialog, Continue with Claude and Use a different login do exactly the same thing. Why?**

For this Sign in with Claude beta problem, check three causes in order:

1. **The browser is logged in to your product.** Your server might jump to your permission screen for both options. Log out and retry.
2. **Your authorization URL carries its own `idp_hint` value.** In that case Claude doesn't add `idp_hint=claude`. Tell Anthropic support that your URL has its own value.
3. **Your server doesn't read the parameter.** Review the code that handles `idp_hint`.

In a correct test from a logged-out browser, **Use a different login** shows your login page.